Mei wants to get outdoors on Saturday but doesn't know which hiking apps exist, let alone which ones work with Claude. She figures she has to research and link one before Claude can help.

She can simply ask Claude to find a trail to hike this weekend. When a request needs an app or service, Claude can suggest a connector, an MCP server from the Connectors Directory, whether or not she has connected it. In this case it can propose a connector for a trail-finding app. Naming the connector isn't necessary, with one exception: for shopping, she does have to name it. Her work account behaves more narrowly, because in chat on Team and Enterprise plans Claude draws its suggestions from the connectors that the organization has added.